`hcaptcha.com` and `*.hcaptcha.com` supply the browser check that runs on the claude.ai and Claude Console sign-in and approval pages, which Claude Desktop on third-party (3P) uses for Import from claude.ai and **Sign in with Claude Console**. On claude.ai, the check also needs `captcha.claudeusercontent.com`. Blocking a host that the check needs can make signing in or approving fail, with a message that the browser couldn't be verified. Cloudflare can check the browser as well, from `challenges.cloudflare.com`, before a page loads.